**Q: For the data model in a riv2025-long-horizon-coding-agent-demo build plan, a quick list of entity names should be enough, right?**

A list of names falls short of what is asked. Under `core_data_entities`, `BUILD_PLAN_TEMPLATE.md` in `anthropics/riv2025-long-horizon-coding-agent-demo` asks the project's `BUILD_PLAN.md` to define each entity that the application manages in five respects: field names and types, required versus optional fields, relationships to other entities, default values, and validation rules. The template says to "be thorough" and gives its reason. The demo's agent uses these definitions to generate schemas, database access patterns, API handlers and UI forms, so four kinds of output draw on this one description.